**Q: The Cowork project I made from a folder on my computer now seems to be in my Claude account, and the original local entry is gone. I never moved it. What happened?**

Claude Desktop did it automatically. It moves projects created from a folder on your computer into your Claude account, and each one keeps its name. Once the move is done, the original local project no longer shows in your projects list, which explains the missing entry. Your folders and files remain on the computer.

Timing depends on the plan. On Pro, Max, and Ultra plans, the move happens in Claude Desktop. On Team and Enterprise plans, it happens only once Chat and Cowork unified (the setting that combines chat and Claude Cowork) is on for you.